A nightly inventory script at a university research office always reports exactly 20 telemetry destinations for the organization's Claude API account. Tomasz, who maintains it, knows that colleagues have set up more than that.

The script calls List Telemetry Destinations, the beta organization endpoint `GET /v1/organizations/telemetry_destinations`, without a page size. The optional `limit` query parameter sets how many destinations come back per page, and it defaults to 20. It accepts values between 1 and 1,000, so Tomasz can ask for a larger page:

```bash
curl "https://api.anthropic.com/v1/organizations/telemetry_destinations?limit=1000" \
    -H 'anthropic-version: 2026-10-21' \
    -H "Authorization: Bearer $ANTHROPIC_API_KEY"
```

Because `limit` is a per-page number, the script should still check `next_page` in the response. A value other than null means that another page exists.